**What actually happens after I type `/big-bets` in Claude Code? Does it run on my laptop, and will I be waiting all day?**

The research happens in the cloud. First a dialog opens, and it tells you whether the run uploads your repository, so you can read that before agreeing. Once you confirm, a cloud session starts in auto mode. A cloud session is a Claude Code session that runs on cloud infrastructure and keeps going after you close your laptop.

As for the wait, most runs finish within an hour. Keep in mind that `/big-bets`, the command that finds and ranks high-value jobs, is in public beta on some plans and requires access to auto mode.